**Q: To save on reasoning tokens I plan to just switch thinking off. That works on every Claude model, doesn't it?**

It doesn't work everywhere. On some Claude models, thinking can't be turned off at all. For those models, the Claude API's `effort` parameter is the main control over reasoning spend.

`effort` scales how many thinking and tool-use tokens the model spends on a problem without changing which model is running. A lower level cuts output tokens and turns while keeping capability intact. The supported range and the default both differ by model, so check the effort levels chart for the model you use and set the level explicitly. Then rerun your eval at each lower level to confirm that quality still clears your bar.